Deliberate re-render boundaries are the only points at which a Claude API application should build its system prompt again under preserved thinking, the check on models such as Claude Fable 5.2 that ties `thinking` blocks to the prompt, tools and messages before them. There are three: a new conversation, a reset invoked by the user, and a request after compaction that sends no thinking blocks. Each boundary should be declared in the application's logs, so that a prompt diff appearing there is not taken for a bug.